A county purchasing manager is asked to acquire an AI assistant for staff and wants to know whether he must deal with the maker or can go through a reseller. His friend, who runs procurement at a private logistics company, is curious whether the same reseller would sell to her.

For Anthropic's Claude, government entities have both options. They can purchase directly from Anthropic, or they can purchase through Carahsoft, through which Anthropic resells and distributes Claude. The county manager can pick either one, and the Carahsoft route makes Claude available on the GSA Multiple Award Schedule and on cooperative contracts such as NASPO ValuePoint and OMNIA Partners. His friend gets a different answer, because Anthropic states that commercial entities are not able to procure via Carahsoft.